**Can't find where the Go client accepts a credentials object**

*Our PHP service hands `googleCredentials` to the client for Claude Models on Google Cloud (Anthropic managed). I'm rewriting it in Go and autocomplete shows nothing similar. Am I missing a field?*

Nothing is missing: the Go SDK has no option for a Google credentials object. In Go, pass an `oauth2.TokenSource` as `TokenSource`, or let the client fall back to Application Default Credentials.

The remaining SDKs accept the object when you create the client. The base name is `credentials`, as in Python, and these SDKs spell it differently:

* TypeScript: `googleAuth`
* Java: `.googleCredentials()`
* PHP: `googleCredentials`
* Ruby: `google_credentials`
* C#: `GoogleCloudClientOptions.GoogleCredential`
* Rust: `.auth(credentials)`